**Does disconnecting a Claude account in Slack erase direct-message notes?**

Disconnecting your own Claude account in Slack leaves in place the notes Claude kept about your one-to-one conversation with it. Deletion happens on a different event, when an Owner disconnects the whole workspace. The reason is where the notes live: with the workspace, not with your Claude account. They are Claude Tag's direct-message notes, one set per one-to-one conversation, held apart from the memory of channels.